A nightly import at Fatima's museum sometimes loads nothing, and nobody finds out until a curator notices missing records. The job never crashes and leaves no message. Fatima has just added code to handle errors and wants to be sure it does not swallow them.

The PR Review Toolkit plugin includes `silent-failure-hunter` for this. The agent looks for silent failures in catch blocks, inadequate error handling, inappropriate fallback behavior and missing error logging, and it flags the severity of each error handling issue it finds. It is meant for use after implementing error handling, when reviewing try/catch blocks, and before finalizing PRs that contain error handling. Any of these requests triggers it:

```
"Review the error handling"
"Check for silent failures"
"Analyze catch blocks in this PR"
```